**Q: Our Claude Code agent has its own Slack channel, but someone apparently let it into a second one. Can I find that grant, and see whether it's allowed to post there or only read?**

Yes. The Claude Compliance API (`GET /v1/compliance/activities`) records `ccr_agent_slack_access_scope_created` when a Claude Code agent is granted access to read or write in an additional Slack channel beyond the one it is assigned to.

```json
{
  "type": "ccr_agent_slack_access_scope_created",
  "agent_id": "cagt_01HX...",
  "can_write": false,
  "slack_channel_id": "C01ABC...",
  "slack_team_id": "T01ABC..."
}
```

The boolean `can_write` says whether the grant includes posting messages in addition to reading, so this example grant doesn't include posting. `agent_id` identifies the agent, `slack_channel_id` the channel and `slack_team_id` the workspace containing it. An empty `slack_channel_id` means the grant covers the entire workspace.